**Reply to a teammate who wanted to use an online JWT decoder**

Hi Devin,

Please don't paste that token into a decoder website. The file that spiffe-helper keeps current for our pod holds a JWT-SVID, the short-lived identity token that Idira Secure Workload Access (SWA) issues. It is a live credential: Workload Identity Federation exchanges it for a Claude API access token.

You can see everything you need without moving the token. We run on Kubernetes, so use `kubectl exec` in the application container. On a VM or a bare-metal host, you would run the command as the workload's user. Then decode the file with `jq`:

```bash
jq -rR 'split(".")[1] | gsub("-";"+") | gsub("_";"/") | @base64d | fromjson
 | {iss, sub, aud, lifetime: (.exp - .iat)}' "$ANTHROPIC_IDENTITY_TOKEN_FILE"
```

It prints the issuer, the subject, the audience and the lifetime in seconds. Check that `iss` is the issuer URL we registered with Anthropic and that `aud` contains `https://api.anthropic.com`. If that audience is missing, the JWT-SVID needs to be requested with the Anthropic audience.

That command suits services that use spiffe-helper. The reporting service works differently: it passes the SDK a token provider, a function that fetches the JWT-SVID from the SWA Agent and keeps it in memory. For that one, set `SPIFFE_ENDPOINT_SOCKET`, then fetch a JWT-SVID and decode it in place. If its container can't run Python, make a test call and read the claims on the **Authentication events** tab in the Claude Console.

Send me the four decoded values, not the token.

Priya